Where does the interleaving beta go for a Claude Haiku 4.5 agent that runs on Amazon Bedrock through `bedrock-runtime`? The agent uses extended thinking (deprecated, but the only thinking type that Haiku 4.5 has) and needs Claude to think between tool calls, which requires `interleaved-thinking-2025-05-14`. On `bedrock-runtime`, that string belongs in the body of the request, in an array named `anthropic_beta`.

```json
{
  "anthropic_beta": ["interleaved-thinking-2025-05-14"]
}
```